The Claude Code installer leaves PATH unchanged in several workplace setups, and in those you add the install directory yourself if a new terminal can't find `claude`. One is a computer where your organization's managed settings apply. Another is a company Mac, identified by a `.plist` file in `/Library/Managed Preferences` for an app that isn't Apple's. A third is a Windows work account, where the `USERDOMAIN` and `COMPUTERNAME` environment variables have different values. These three are only some of the setups in which the installer skips the update.